**My Claude Code plugin declares `{ "name": "secrets-vault", "version": "~2.1.0" }`. Which release do my users actually end up with?**

Claude Code resolves that version constraint against git tags on the repository that hosts `secrets-vault`. Release tags follow the pattern `<plugin-name>--v<version>`, so it looks at tags beginning with `secrets-vault--v` and picks the highest one that satisfies `~2.1.0`. In practice that means the newest `2.1.x` patch and never `2.2`.

One exception applies: if that highest matching release doesn't support the Claude Code version a particular user runs, that user can receive an earlier release that still falls inside `~2.1.0`. Tag-based resolution works only for git-backed sources. Dependencies with an `npm`, `archive`, or `command` source aren't resolved this way.